**Was Anthropic's Prompt Engineering Interactive Tutorial built around Opus?**

No. The tutorial was written to use Claude 3 Haiku, which its README called Anthropic's "smallest, fastest, and cheapest model." The same README mentioned two other models, Claude 3 Sonnet and Claude 3 Opus, and described both as more intelligent than Haiku, with Opus the most intelligent. The main README of the anthropics/courses repository gives a reason: the courses often favor Claude 3 Haiku, the lowest-cost model, to keep API costs down for students following along. It adds that learners are free to use other Claude models if they prefer.